Browsing the Protein Data Bank, a structural biologist finds several entries for her target: some show the domain alone, others show it bound to its natural partner or to an existing binder. She wonders whether the bare structure is enough for a design run.

The guide for Binder Gauntlet, the de novo miniprotein binder skill in Anthropic's `anthropics/life-sciences` marketplace, says to include the complexes if they exist. It gives two reasons. Complexes with natural partners or existing binders show which surfaces of the target are functional. They also supply the positive controls, the known binders that go through the same screen as the new designs.

She therefore downloads the bound entries along with the domain alone, as mmCIF or PDB files. Experimental structures containing the domain are a required input for every Binder Gauntlet run.